Kenji, a game developer, added an MCP server so Claude Code could use tools from an analytics service. The status says connected, but none of that server's tools are showing up in Claude's work.

He runs `/mcp` inside a session and selects the server to view its tool list. An empty list means the server started and registered no tools. The usual reason is a required environment variable that was never supplied, such as an API key. The server's own documentation lists the variables it needs.

Claude Code offers two places to supply one. On the command line, pass `--env KEY=value` to `claude mcp add`. In the project's `.mcp.json` file, put the variable in the `env` field of that server's entry. After editing `.mcp.json`, Kenji restarts the session, since Claude Code reads the file at session start.